Skills in Claude.ai were individual to each user as of Anthropic's November 19, 2025 article on creating Skills, which described org-wide management and sharing capabilities as coming soon. Skills are custom instructions that extend Claude's capabilities for specific tasks or domains. To get started, the article told Claude.ai users to enable Skills in Settings → Features and to create a first project at claude.ai/projects.